A product manager at a training company needs to explain to stakeholders, in order, what happens between the end of a Zoom session and the moment the recording appears in the company's own bucket. She also wants to know when the copy on Zoom can go.

The partner-built Zoom plugin in anthropics/knowledge-work-plugins lays out its Recording Download Pipeline as five steps. First, the meeting ends and the cloud recording completes. Second, the company's endpoint receives the `recording.completed` webhook. Third, the server downloads the recording via the API. Fourth, it uploads the recording to the company's storage. Fifth, and optionally, it deletes the recording from the Zoom cloud. The plugin's S3 example places that deletion after a successful upload, as a commented-out line: `// await deleteZoomRecording(uuid);`. Teams that want to keep the Zoom copy simply skip step five.